**Escaping angle brackets in async tool results**

Angle bracket escaping is a practice that lowers prompt injection risk, without removing it, for async tools on the Claude Messages API, where a tool's result can arrive long after its call. Before third-party text goes into a tool result, the application replaces `<` with `&lt;` and `>` with `&gt;`. Text that Claude must see exactly, such as source code that it edits, is the exception and stays unescaped. In Python:

```python
def escape_brackets(text):
    return text.replace("<", "&lt;").replace(">", "&gt;")
```